**Q: New here. How do I actually give Claude a website login to remember?**

You save it during a sign-in, using saved logins (in beta, rolling out gradually on Pro, Max, and Ultra plans in the US):

1. Ask Claude to do something that requires signing in.
2. When the sign-in card shows up, open the form and enter your details.
3. Check "Save for next time," then select "Continue."
4. Pick a permission mode: "Ask every time," where you approve each sign-in with a passkey, or "Always allow," where Claude can sign in without asking.
5. Finish with "Save and sign in" or "Always allow and sign in."

If you'd rather not store anything, leave the box unchecked or select "Sign in without saving."